**Q: I launched my Claude Agent SDK script from a different folder today, and my project's hooks and skills didn't load. I thought the working directory only affected file paths?**

It affects more than that. Claude Code, which runs the Agent SDK session, reads the working directory to determine three things:

- which project's settings and hooks load
- where the session's skills are discovered
- which project a stored session belongs to

The working directory comes from the `cwd` option, and it defaults to your process's working directory. Starting the script from another folder with `cwd` unset points all three at that folder. Set `cwd` explicitly to the project path, in either TypeScript or Python, and the launch location stops deciding them.